Nadia loads token-creation records for her company's coding sessions into a warehouse table. Some rows carry fields that others lack, and she has been sorting them by hand to work out where each came from.

The Compliance API labels them already. On a `ccr_agent_proxy_anthropic_oidc_token_minted` activity from `GET /v1/compliance/activities`, which records the Claude Code agent proxy minting a short-lived identity token, `issuance_path` says which record of the issuance the event is. It takes one of four values: "broker_report", "direct", "proxy_record" or "unspecified". Events published before the field existed are "unspecified".

Nadia can make it a column and group on it in Python:

```python
from collections import Counter
by_path = Counter(e["issuance_path"] for e in minted_events)
```

Her older rows may fall under "unspecified", so her loader must accept that value.